A pattern of violating community standards ends a person's public interaction within the community for good. Such a pattern includes harassment of an individual, aggression toward or disparagement of classes of individuals, or sustained inappropriate behavior. Community leaders apply this consequence at the fourth level of their Community Impact Guidelines, named Permanent Ban, in the Code of Conduct of the GitHub repository anthropics/claude-code-playground.